Who renews this? The on-call lead at a parking-meter software vendor asks it during a planning meeting about linking Claude to the meter fault log. The team has chosen to sign the proxy's certificate with the tooling it already runs, and someone assumed renewal would happen automatically.

That choice is the your own server certificate option for MCP tunnels in Claude Enterprise. The team creates the certificate authority (CA), an Owner (Owner or Primary Owner) adds it in claude.ai, and the CA key stays in the team's own certificate system rather than in the deployment.

Renewal belongs to the team. The tunnel stack's setup component issues and renews the server certificate only under the other two options, setup token and your own CA. Because the vendor issues this certificate, its engineers must check and renew it themselves.